**My Python continuation after a paused search sends back only the text I pulled out of the response. What should I send instead?**

Send `response.content` whole. When `stop_reason` is `pause_turn`, the Claude Messages API's server-tool loop hit its iteration limit, and the next request needs the original user message, the untouched content as an `assistant` message, and the same tool definition:

```python
if response.stop_reason == "pause_turn":
    messages = [
        {"role": "user", "content": "Search for latest AI news"},
        {"role": "assistant", "content": response.content},
    ]
    continuation = client.messages.create(
        model="claude-opus-5-6",
        max_tokens=4096,
        messages=messages,
        tools=[{"type": "web_search_20250305", "name": "web_search"}],
    )
```

This Anthropic Python SDK snippet covers web search and sends no container ID. If your response includes a `container`, pass its ID back as well. The pattern isn't for requests that enable Resumable Messages (beta), which continue with a resumption token.